Marta is the Owner of a small architecture firm's Claude Team plan. A colleague heard that the project tracker he built with Claude can be installed as its own app, and he asks Marta where that is controlled.

Installing artifacts as apps is a beta feature, and on Team and Enterprise plans its controls are in Organization settings > Artifacts. Three settings appear there: Install as app, App permissions, and Full access to the computer. Marta can change them because she is an Owner. Primary Owners can too, as can Enterprise custom roles with the appropriate admin permissions.

If Marta opens the page and doesn't find the three settings, the beta hasn't reached her organization yet. Once they appear and she changes one, her colleague may not see the effect at once, because a change takes up to about an hour.